**Can project memory notes be recovered after removing an import?**

Whether a deleted project's memory notes can be restored depends on the version of Claude Desktop on third-party (3P). Older releases leave the notes on the computer, hidden from the app, where an administrator can bring them back; they also detach user-started sessions from their project. Newer releases erase the notes along with the project, losing any that the new export file lacks, but preserve projects where the user began a session. The newer behavior of **Remove** in **Import history** begins with version 20.24353.0.